**Okay, say I've got Claude Code installed and there's a bug somewhere in my project that I can't locate. What do I actually do, and what does it do?**

You start by describing the issue you're facing. Anthropic's debugging article of October 28, 2025, "Fix software bugs faster with Claude," says you then partner with Claude on three tasks: analyzing the whole codebase, tracing the problem across multiple files, and implementing targeted fixes. The division of labor the article describes is that Claude Code, the command line tool, takes on the investigation so that you can keep your attention on building. It adds that Claude Code asks permission by default before it modifies files.